**Revoked Google Cloud access, but the agent session is still running**

*Pulled the IAM role. Managed Agents session still going. Claude Models on Google Cloud (Anthropic managed). Bug?*

This is expected behavior. Google Cloud IAM controls access on that platform, but revoking Google Cloud access does not halt a Claude Managed Agents (beta) session that is already running.

To stop the session, send it a `user.interrupt` event by itself. The model response stops immediately, although a tool call in progress can complete first. An interrupt ends no workflow run, so if any are open, also send a `user.message` asking the agent to stop them. Once the session is `idle`, archive it to keep its history and block new events, or delete it permanently. Neither action is possible while the session is running.